One stubborn disk remains in a map-tiling company's cluster, long after its agent session was deleted without being archived. The on-call developer is tempted to remove it immediately.

Self-hosted Claude Managed Agents on Kubernetes lets you free such a volume by hand, with verification first. With the server's port forwarded and `ANTHROPIC_API_KEY` set, ask for the session using the `ant` CLI:

```bash
ant --base-url http://127.0.0.1:8400 beta:sessions retrieve --session-id <session-id>
```

Continue only if the answer is `404 Not Found` with `Session not found`. If a session prints, stop, because it isn't deleted.

Then delete the Kubernetes object that owns the volume:

```bash
kubectl -n cma delete sandboxes -l anthropic.com/session-id=<session-id>
```

That form is for Google Kubernetes Engine; other clusters use `sandboxclaims` in place of `sandboxes`. The session's `/workspace` files go with the object unless the storage class's reclaim policy is `Retain`.